Thinking blocks and images do not appear in a remote session transcript from the Claude Compliance API. What a reader does get is the prompts the user sent, the responses the assistant gave, the tool calls made, and the results those calls produced. The endpoint that supplies this content is "Retrieve remote session messages", whose path is `/v1/compliance/apps/sessions/remote/{claude_remote_session_id}/messages`.